A sanity check against the monthly bill tests whether an estimated Claude API cost baseline is believable. The baseline is the project's starting cost per task, and an estimated one is built from code and token counts. When the estimate and the known bill diverge, the cause is usually multi-turn history growth: conversation history that accumulates across turns and that a single-turn estimate missed. It is the usual explanation and the first to examine, though not a guaranteed one.